**We've used the Claude Tag Slack data sources for a while, but `slack_grid_channel` looks different from the other levels. What does it actually return?**

It returns Slack's own identifiers instead of an `slch_` or `slws_` one. In the Anthropic Terraform provider's `anthropic_beta_claude_tag_slack_channel` data source, `sources.model.slack_grid_channel` and `sources.reply_mode.slack_grid_channel` each hold a nested `slack` attribute, described as "Slack's own identifiers for the channel under that other workspace." Inside it are two read-only strings. `channel_id` is Slack's identifier for the channel, starting with `C` or `G`, such as `C0456EFGH`. `workspace_id` is Slack's identifier for the workspace the channel is in, starting with `T`, such as `T0123ABCD`. The full path for the first is `sources.model.slack_grid_channel.slack.channel_id`.